Using Anthropic's Python SDK, a developer started a research helper for a real-estate firm. It began as a single request. Now she is writing code that reads Claude's reply, runs whatever tool it asked for, sends the result back and repeats until the job is done, plus somewhere for all this to run.

She has reached the line between two levels of Anthropic tooling. The `ant` CLI, the client SDKs and the libraries are for calling the Claude API yourself: you send each request and handle each response. Claude Code, the Claude Agent SDK and Claude Managed Agents work at a higher level, providing the agent loop, tool execution and runtime that she is assembling by hand. For her helper, the Claude Agent SDK builds agents in a process she operates, and Claude Managed Agents runs them in Anthropic's managed infrastructure.